**Q: I run an ops team, and I'm wary of the AI developers getting their own monitoring tool that nobody else looks at. Wouldn't Datadog Agent Observability be one more silo?**

Datadog says the product is meant to avoid exactly that. In its Claude Marketplace listing, Datadog claims that Datadog Agent Observability keeps AI systems reliable "without adding another silo." The way it does so, by Datadog's account, is to bring AI builders into the same platform that SRE (site reliability engineering) and DevOps teams already use. The people who build the agents and the people who operate the systems then work in one shared platform.